**Q: Watching the merchant agent from `commerce-agents`, it looks like tools start running before the model has finished its response. Is that real?**

It is. `merchant_agent_runtime` dispatches tool calls eagerly, under the name `eager_tool_dispatch`: a call executes the moment its content block closes, while the model is still writing the rest of the round.

Two related behaviors affect what the portal sees. The `eager_partial_frames` option changes the `ui_partial` frames, which carry a component while its call streams, from structural changes to every visible change. A call's `status` line is also sent out as the `label` of the `tool_call` event.